The standard that governs a trial's regular monitoring is ICH GCP, meaning International Conference on Harmonisation Good Clinical Practice, and the same standard must be followed by an independent audit if one is conducted. This requirement is set out in the instructions for Section 10.1.8 (Quality Assurance and Quality Control) of the NIH/FDA protocol template for Phase 2 and 3 trials, which the clinical-trial-protocol skill in the anthropics/healthcare GitHub repository includes as an asset.